Marisol tutors high-school chemistry and tried Claude on the Free plan for a few weeks. She has decided to stop, and she wants the account gone rather than left idle. Claude's own settings handle this for consumer accounts: Claude Free, Pro and Max, including accounts on those plans that use Claude Code.

She logs in and clicks her initials or name in the lower left corner. From there she selects "Settings," then "Account," then clicks "Delete Account" and follows the prompts.

Because Marisol is on the Free plan, she has no subscription to deal with. Someone on Pro or Max would first have to cancel the subscription and wait for it to lapse at the end of the current period. Either way, the deletion is permanent, and saved chats can no longer be reached afterward.